**Q: My old Claude Code Action workflow used `override_prompt` with `$PR_NUMBER`, `$REPOSITORY` and `$CHANGED_FILES`. What do I write instead in v1.0?**

In v1.0 of Claude Code Action (anthropics/claude-code-action), `override_prompt` is deprecated and replaced by the `prompt` input. In place of the v0.x template variables, the prompt uses GitHub context variables such as `${{ github.repository }}` and `${{ github.event.pull_request.number }}`. The migration guide converts a v0.x security template into this:

```yaml
- uses: anthropics/claude-code-action@v1
  with:
    prompt: |
      REPO: ${{ github.repository }}
      PR NUMBER: ${{ github.event.pull_request.number }}

      Analyze this pull request focusing on security vulnerabilities in the changed files.

      Note: The PR branch is already checked out in the current working directory.
```

The converted prompt has no variable in place of `$CHANGED_FILES`. It refers to "the changed files" in plain words.